**Do I need my own expiry check around the ant access token?**

*I'm writing a bash helper that calls the Claude API with the token from `ant auth print-credentials --access-token`. I assume that command just dumps whatever is stored, so I was going to write logic to detect a stale token first. Necessary?*

The `ant` CLI does that check itself. When you run `ant auth print-credentials --access-token`, it refreshes the active profile's access token before printing if the token has expired or is close to expiring.

The refresh happens when the command runs, so have your helper call it as it builds each request:

```bash
-H "Authorization: Bearer $(ant auth print-credentials --access-token)"
```